After reading a risk analysis of a new recommendation feature, a lawyer asks what she should actually do next and hopes the document will lay out her moves.

The feature-risk-assessment skill in Anthropic's product-legal plugin, part of the claude-for-legal repository, tells Claude to end with a next-steps decision tree, following the `## Outputs` section of the plugin's CLAUDE.md configuration file. The tree has five default branches: draft the X, escalate, get more facts, watch and wait, and something else. The skill treats these as "a starting point, not a lock-in," and tells Claude to customize the options to what it just produced, so the branches fit this particular assessment. Claude's part is to present the tree. As the skill puts it, "The tree is the output; the lawyer picks."